**I'm about to hand-write all the handling for Claude's browser tool calls. Is there a shortcut I'm missing?**

There is, if you work in Python or TypeScript. The SDKs for those two languages include a browser toolset class, which is in beta, and the SDK toolsets are the recommended place to begin with the browser use tool (`browser_toolset_20260801`). You can start from a partner's integration, or from the guidance on browser and computer use with the SDK toolsets. The alternative is the one you were planning: handle the tool calls yourself, reading each `tool_use` block from the Claude API response, running it in your browser, and returning a `tool_result`. The beta label belongs to the SDK class, while the tool itself is stable.